A command-line utility for inspecting server logs is written in Go, and it launches a local Model Context Protocol (MCP) server as a child process. Its maintainer has started writing structs that map the server's tool definitions onto Claude API tools, and he would rather import something.

The Anthropic Go SDK provides client-side MCP helpers, which are functions for converting between MCP types and Claude API types when an app manages its own MCP connection. They live in the SDK's `mcp` subpackage, which builds on the MCP Go SDK. He fetches the subpackage like this:

```bash
go get github.com/anthropics/anthropic-sdk-go/v2/mcp
```

From there, `mcp.NewBetaTools(tools, session)` replaces his mapping structs for tools. The subpackage also has `mcp.ToMessage(message)` for prompt messages, plus `mcp.ResourceToBlock(resource)` and `mcp.ResourceToFile(resource)` for resources.